**The `prompt` input and mode detection**

The `prompt` input decides how the Claude Code GitHub Action runs. The Action inspects your workflow configuration and chooses one of two modes from it. A workflow that omits `prompt` gets interactive mode, in which Claude waits for a trigger phrase (`@claude` by default). A workflow that supplies `prompt` gets automation mode, in which Claude starts without waiting for a mention. This step has no `prompt`, so it is interactive:

```yaml
- uses: anthropics/claude-code-action@v1
  with:
    anthropic_api_key: ${{ secrets.ANTHROPIC_API_KEY }}
```